**Spotting an overbroad subpoena**

A request category that is overbroad and has no tie to the claims or defenses of the underlying case is a fishing expedition. Looking for one is part of testing a subpoena's reach, along with checking whether the categories correspond to documents the company plausibly holds. Place-of-compliance limits also matter, and since they vary among trial, document and deposition subpoenas, they must come from the researched rule for the forum. These checks make up the scope analysis in the `subpoena-triage` skill of Anthropic's litigation-legal plugin (claude-for-legal repository).